**`ALLOWED_COMMANDS`: an allowlist check in Python**

`ALLOWED_COMMANDS` is a sample allowlist, the set of executables that an application permits when running commands for the Claude API bash tool (`bash_20250124`). Validation happens before execution, and anything unlisted is refused. In this excerpt, `tokens` is the result of `shlex.split(command)`:

```python
ALLOWED_COMMANDS = {"ls", "cat", "echo", "pwd", "grep", "find", "wc", "head", "tail"}

executable = tokens[0]
if executable not in ALLOWED_COMMANDS:
    return False, f"Command '{executable}' is not in the allowlist"
```

Prefer this over a blocklist, which misses commands it did not anticipate. The check supplements isolation in a container or virtual machine; it is a tripwire, not an enforcement boundary.